**Q: I added group_by[]=user_id to a working plugin usage call that has order_by=plugin_name, and now I get a 400. Why?**

That combination is rejected. On the Claude API's beta `GET /v1/organizations/analytics/plugins` endpoint, `order_by` accepts `plugin_name` (the default), `distinct_user_count`, `install_count` or `invocation_count`, and any other value returns 400.

There is a further rule when the request has `group_by[]` or a filter on `product`, `rbac_group_id` or `user_id`. In that case, explicitly sending `order_by=plugin_name` returns 400, and so does sending `order` without `order_by`. Remove both sort parameters, or sort by a metric:

```
GET /v1/organizations/analytics/plugins?date=2026-03-02&group_by[]=user_id&order_by=invocation_count
```